Up to 15 seconds of waiting, followed after a failure by as many as three retries across the next two minutes: that is how the Claude for M365 add-in (Excel, PowerPoint, Word, and Outlook) reads its OpenTelemetry collector settings in a Claude Enterprise organization. The read happens at load and again when a user signs in. A collector configured through any other channel is not read on this schedule, which belongs only to one set in the Claude admin console.